**Annotated prompt: the "Communicating clearly" text for Claude Fable 5.2**

Claude Fable 5.2 earned good marks for writing from early testers, who placed it above Claude Fable 5.1 and close to Claude Opus 5.5 in clarity. Reports after long agentic work pose a separate problem: their readers usually never saw the tool calls or files involved, so the report has to make sense alone. Anthropic suggests a system prompt section for final reports and handoffs, to be adjusted to your readers and product. Three excerpts show its logic.

```text
Write for an intelligent but low-context reader.
```
This line fixes the audience. The surrounding text asks for self-contained messages, key points in the first few sentences, and no undefined references early on.

```text
Do not use a term or abbreviation that you made up during the work.
```
Labels coined mid-task mean nothing to someone switching in from other work.

```text
Write mostly in the style of ASD-STE100 Simplified Technical English: short sentences, one idea per sentence, active voice, and consistently using the same word for the same thing.
```
The text pairs this with flowing prose where ideas connect, bullets for lists of separate items, and concision that retains key context.

Clear out unneeded style rules before adding the section. Claude Fable 5.2 sticks closely to such rules, and a rigid one such as "one instruction per sentence, in 20 words or fewer" can produce choppy prose.

On agentic tasks in Anthropic's testing, the full text made Claude Fable 5.2's final reports less dense and cut semicolons, and on workflow automation tasks it shortened sentences. Instructions about length or required details can be added as the use case demands.